Noor, a security engineer at a fintech startup, audits the proxy her team built for Claude. It verifies the signature, issuer, audience and expiry, then lets the request through. A teammate argues that a token signed by Anthropic is proof enough.

For a Claude Tag gateway, the service you run between Claude and your internal systems, it isn't. All organizations' tokens come from the same issuer, so the gateway must implement its own subject check, confirming each token belongs to your organization.

The strongest form, when the use case allows it, accepts only an explicit list of your own agents' full subjects, an agent being Claude's identity in one Slack channel. The minimum is either to reject any token whose `sub` doesn't start with your **Subject prefix** (`wimse://identity.anthropic.com/org/<your organization ID>/agent/`) or to pin `iss` and `tenant` together, `tenant` being your organization ID.